**Traces from Office agents reach our custom OTEL collector fine, but there are zero metrics. Misconfigured?**

No, that's the expected behavior. Office agents don't send metrics to custom OpenTelemetry collectors. The `office_agent.*` counter namespace routes to Anthropic only.

The information is still available to you in another form. Every time one of those counters increments, the increment also appears as a span event, an event recorded on whichever span is active at that moment. The same signals are therefore present in your traces, and you can read them from the span events your collector already receives. This applies to custom collectors in Claude Enterprise organizations and in direct-provider deployments on Amazon Bedrock, Google Vertex AI, or a gateway.